The DPA playbook in the practice profile template of Anthropic's privacy-legal plugin (claude-for-legal repository) sets out a team's positions on data processing agreements, split by role. For customer DPAs, where the company is the processor, the columns are "Our standard", "Fallback" and "Never". For vendor DPAs, where the company is the controller, they are "We require", "Acceptable" and "Never accept". The playbook also records "The one thing", meaning the DPA term that is an automatic no, and any deltas between the team's DPA template and its stated positions.